Questions about a firm's collections, billing, and other financial data go to one part of the Litera connector for Claude, while listing clients, searching matters, and understanding relationships go to another. The financial questions are handled by Foundation Finance, and the client, matter, and relationship work by Foundation 365. A firm needs the corresponding Litera Foundation product for whichever of the two it uses.